**Wouldn't it have been cleaner for MCP servers to declare task support per request type? I've built protocols before and implicit detection feels loose.**

The authors of SEP-1686, the Model Context Protocol tasks proposal created 2025-10-20, weighed that and decided against it. Support for tasks (call now, fetch the result later) isn't necessarily uniform: one server might offer them for some request types and not for others. It may not be fixed either, since runtime conditions such as load or resource availability could change what the server supports. That kind of per-request variation is hard to express through capabilities.

Their judgment was that granular declarations for each request type would make the protocol significantly more complicated without a substantial payoff. SEP-1686 records the design as it was accepted; consult the current specification for authoritative rules.